# Self-test: operating the MCP connector

The MCP connector is the beta Claude Platform feature that links Claude to remote Model Context Protocol (MCP) servers without a separate MCP client. Answer each question before reading its solution.

**1. A new organization has never opened its Console settings. Is the connector allowed?**
Yes. **Allow access to the MCP connector** is on by default. It sits on the Claude Console's **Capabilities** page, https://platform.claude.com/settings/capabilities, and an organization admin can turn it off. The setting is offered only on the Claude API, Claude Platform on AWS, and Claude Models on Google Cloud (Anthropic managed).

**2. An admin turns it off at 14:00. At 14:20 a request with `mcp_servers` still succeeds. Is something broken?**
Not necessarily. A change may need as long as an hour to apply.

**3. A team uses Claude Managed Agents rather than the Messages API. Does the setting matter to them?**
It does. While the setting is off, Managed Agents sessions are unable to use MCP servers.

**4. An MCP server returns a tool result through the connector. Which retention terms apply?**
Anthropic's standard data retention policy applies. The connector falls outside zero data retention (ZDR) arrangements, and this holds for tool definitions as well as execution results.

**5. A request carries the beta header `mcp-client-2025-04-04` and a `tool_configuration` field inside its server definition. Which two edits migrate it?**
That header is deprecated. Replace it with `mcp-client-2025-11-20`, and move the tool configuration into the `tools` array as an MCPToolset object, an entry with `"type": "mcp_toolset"`.

**6. What can the MCPToolset pattern express?**
It can allowlist tools, denylist tools, and configure tools individually.